**How to delete a Code Artifact with the Compliance API**

Removing a Code Artifact through Anthropic's Compliance API is permanent. The steps below go from viewing the available Artifacts to interpreting the response to a deletion.

**1. See which Artifacts exist.** Call List Code Artifacts:

```
GET /v1/compliance/apps/code/artifacts
```

The result covers Artifacts owned by organizations that sit under the parent organization.

**2. Check the target before sending anything.** The delete request names one Artifact through the `{artifact_id}` placeholder in its path. There is no version identifier in that path, and the operation takes every version of the Artifact with it. It is destructive and cannot be undone, so a request sent for the wrong Artifact cannot be reversed.

**3. Send the request.** Call Delete Code Artifact:

```
DELETE /v1/compliance/apps/code/artifacts/{artifact_id}
```

This permanently deletes the Code Artifact together with all its versions.

**4. Read the response correctly.** A 200 status from this endpoint reports two things: the deletion has been initiated, and the Artifact is claimed. It does not report that the content is already gone. Content removal completes asynchronously, meaning that it finishes separately from the request and response. A script that logs the outcome of a 200 is accurate if it records that deletion has started, and it overstates the result if it records that removal has finished.